A yoga instructor streams live classes through her studio's site and finds the screen cluttered. She wants no invite or record buttons, she wants students to skip the camera check, and she wants everyone shown in a grid.

Her site uses Client View of the Zoom Meeting SDK for Web, where `ZoomMtg.init()` takes display options. The `zoom-meeting-sdk-web` skill in Anthropic's knowledge-work-plugins repository describes them. `showMeetingHeader` shows the meeting number and topic and defaults to true. `disableInvite`, `disableRecord` and `disableJoinAudio` hide the invite button, the record button and the join audio option, and each defaults to false. `disablePreview` skips the A/V preview and also defaults to false. The `defaultView` option accepts `'gallery'`, `'speaker'` or `'multiSpeaker'`.

```javascript
ZoomMtg.init({
  leaveUrl: 'https://yoursite.com/meeting-ended',
  disableInvite: true,
  disableRecord: true,
  disablePreview: true,
  defaultView: 'gallery',
});
```